**`interleaved-thinking-2025-05-14`: which models, and for what?**

Four models take it: Claude Opus 4.5, Claude Sonnet 4.5, Claude Haiku 4.5 and Claude Sonnet 4.6. It's a Claude API beta header that enables interleaved thinking (thinking between tool calls, about each tool result) on requests that use manual extended thinking, meaning `thinking: {"type": "enabled", "budget_tokens": N}`.

Some caveats apply to that list. On Claude Sonnet 4.6 the header is deprecated. Claude Opus 4.5 is deprecated on Anthropic-operated platforms, and Claude Sonnet 4.5 is retired except on Amazon Bedrock (`bedrock-runtime`). Requests with adaptive thinking (`type: "adaptive"`) don't need the header, since they interleave automatically. Claude 4.7 and later models reject manual extended thinking with a 400 error.